**Q: I assumed deleting a telemetry destination in the Claude API was a soft delete that I could undo later. How do I bring one back?**

You can't. Deletion through the beta endpoint `DELETE /v1/organizations/telemetry_destinations/{destination_id}` is permanent. After the call succeeds, the destination can't be restored. It also can't be read or listed, so you can no longer look it up.

The same call deletes the destination's workspace list, and the Claude API stops sending spans there. If you may want to know later how a destination was set up or which workspaces it covered, note that down before deleting, and confirm that the `tdst_...` ID in the URL is the one you mean to remove.